**My campaign notes are a mess, just half-sentences from a few meetings. Do I have to clean them up into a proper outline before Claude can make a brief out of them?**

No. Building a campaign brief is one of the example tasks for Claude Cowork, and its starting point is rough notes. Claude turns those notes into a formatted campaign brief.

Cowork is meant for work that you hand off. You brief Claude on the task, step away, and come back to a result that's ready for your review. If you haven't used Cowork yet, three setup steps come first: open Claude, run the guided setup, and point Cowork at where the work lives.